When a Claude call fails, a crossword-hint service in C# inspects the error text for words like "rate" to decide what to log. The check is fragile, and the dashboard lumps throttling together with server trouble.

Typed exceptions from the Anthropic C# SDK replace that string matching. They are defined in the `Anthropic.Exceptions` namespace, which includes `AnthropicRateLimitException`, `Anthropic5xxException` and `AnthropicApiException`, among other exception types. With that import, each kind of failure gets its own `catch` clause:

```csharp
using Anthropic.Exceptions;

try
{
    // request a hint through client.Messages.*
}
catch (AnthropicRateLimitException)
{
    // log as rate limited
}
catch (Anthropic5xxException)
{
    // log as a 5xx error
}
catch (AnthropicApiException)
{
    // log as an API error
}
```

Importing `Anthropic` or `Anthropic.Models.Messages` alone does not bring these classes into scope.